The REVIEW.md file of anthropic-sdk-typescript tells reviewers to leave certain things out of their reports. Its general list includes what an application can do to its own process, credentials or telemetry. Its rules specific to the repository's hand-written code add one more item: a plain cast of a middleware's `ctx.options.body` to its generated type, with no runtime check.